If the Activity Feed is all that an integration needs from the Claude Compliance API, `GET /v1/compliance/activities` is the endpoint to call, and the user data endpoints can be left alone. The distinction matters for one key type, which those endpoints reject with a 403 `permission_error` since it has no way to carry the `read:compliance_user_data` scope. That type is the Console Admin API key, prefixed `sk-ant-admin01-...` and made on the Claude Console's Admin keys page.